Graph, LaunchNotes' developer productivity solution built on Claude in Amazon Bedrock, cuts stand-up meeting time by 50%, according to Anthropic's case study on LaunchNotes. The case study attributes the reduction to personalized, automated updates. It lists this result among those achieved by teams using Graph, which draws its data from GitHub, Jira, and Linear.